Code that assumes every reply includes something to print or parse as text needs a review before it calls `claude-opus-5-6`. The setups that matter are those in which the model gives its answer through a tool. For those setups, the migration to Claude Opus 5.6 includes handling responses with no text. All supported starting models share this Messages API step, so a project coming from Claude Sonnet 5.6 does it just as one coming from Claude Opus 4.5 does.